**Q: My status line script prints three lines with a Markdown link to our budget page, but only one line shows and the link isn't clickable. What gives?**

That is how the status line in Claude Desktop on third-party (3P) handles output. It shows only the first non-empty line of the program's standard output, read as UTF-8, up to 200 characters. Your second and third lines are never displayed. Markup and links show as plain text, so a Markdown link appears as its literal characters. When the line is wider than the message box, it ends in "…", and the full text appears when the user hovers over it. Put the most important information at the start of a single line.